Searching a codebase for model strings is a necessary step in a move from Amazon Bedrock to Claude Platform on AWS, because the IDs differ between the platforms. Take Claude Haiku 4.5. In `bedrock-runtime` code you would find a `us.` or `global.` inference profile prefix in front of `anthropic.claude-haiku-4-5-20251001-v1:0`. In `bedrock-mantle` code you would find `anthropic.claude-haiku-4-5`. Whichever one turns up, the value to write for Claude Platform on AWS is `claude-haiku-4-5`.